**Why one of two services works on Claude and the other does not**

Two services sit behind a real-estate listing writer, both using an official OpenAI SDK. After the team pointed them at `https://api.anthropic.com/v1/` for a trial, the older service produced listings, and the newer one could not be made to work.

The difference is the endpoint. The newer service calls the Responses API (`POST /v1/responses`), which the OpenAI SDK compatibility layer for the Claude API does not support. Requests have to go to Chat Completions (`POST /v1/chat/completions`), as the older service's already do. In Python, with `client` as the OpenAI client configured for Claude, the call is:

```python
response = client.chat.completions.create(
    model="claude-opus-5-6",
    messages=[{"role": "user", "content": "Describe a two-bedroom flat near the park."}],
)
print(response.choices[0].message.content)
```

Porting the newer service to this call lets the team include it in the comparison.